**I figured the Anthropic SDK covers everything on Amazon Bedrock, including seeing which models are available. True?**

Not for Anthropic's "List available models" example. That example relies on AWS's own Bedrock client, which you install alongside the Anthropic SDK. The addition for each language is:

| Language | What to add |
|---|---|
| TypeScript | `npm install @aws-sdk/client-bedrock` |
| C# | `dotnet add package AWSSDK.Bedrock` |
| Go | `go get github.com/aws/aws-sdk-go-v2/service/bedrock` |
| Java | `software.amazon.awssdk:bedrock` in your build |
| Ruby | `gem "aws-sdk-bedrock"` in the `Gemfile` |

Ruby developers should read the name closely: `aws-sdk-bedrock` is a different gem from `aws-sdk-bedrockruntime`, which belongs to the basic Ruby install for calling Claude on the `bedrock-runtime` endpoint.